Agent Skills on Claude Platform have no practical limit on bundled content. A Skill is a directory on a virtual machine, and the files in it use no context until Claude accesses them. An author can therefore include comprehensive API documentation, large datasets or extensive examples. Whatever goes unused in a task carries no context penalty.